`mcp__session_info__conversation_search` became a single sufficient entry in `disabledBuiltinTools` with Claude Desktop v20.3155.1 (2026-12-24) for third-party (3P) deployments. Listing it keeps Claude from searching, listing, and reading a person's other chats and tasks. One exception remains: a project's main chat can still read its threads. Administrators should update all devices before they remove other `mcp__session_info` entries.